**Skills that read their own files broke in our Code sessions. We use `blockReadsOutsideWorkingDirectories` and a merged policy. What should I check?**

Check your Claude Code policy for `allowManagedPermissionRulesOnly`. In Claude Desktop on third-party (3P), setting `parentSettingsBehavior` to `"merge"` in Claude Code managed settings layers Claude Desktop's policy under your Claude Code policy. In that setup, `allowManagedPermissionRulesOnly` is one of two keys that weaken `blockReadsOutsideWorkingDirectories`. It takes away the session's read access to its plugin and attachment folders, and skills that read their own files stop working as a result. If you rely on the block, remove the key from the Claude Code policy. Do the same for the other key, `sandbox.filesystem.allowManagedReadPathsOnly`, which limits the block to Claude's file tools.